A manager using an expense approval app taps Approve a moment after a colleague interrupted the agent. The developer's logs show the thread turn active and then quiet again, so he wonders whether the reimbursement call went ahead.

His app runs on Claude Managed Agents (beta) with async tools, in which the agent makes tool calls from scripts. The interrupt ended the script, and the server closed its open call by writing a result with `is_error` set to `true`. An answer sent for a call that is already closed has no effect on that call.

The status change came about because the thread can still go `running` and then idle again after such an answer. The app therefore shouldn't read `running` as proof that the approval took hold. The call's result event shows that the server closed it.